Guests at Leila's six-room guesthouse will soon get AI-written answers to their booking questions. She worries about a wrong answer going out unseen, about guests assuming she typed every word, and about someone with a real problem having no way to reach her.

Claude Academy's AI Fluency for Small Businesses course groups these concerns under Diligence, one of the four dimensions of its 4D Framework. For a customer-facing AI automation, the course names three practices: review outputs before they reach customers, be honest about AI's role, and provide a clear path to a human. In Leila's case, she reads the drafted answers before guests receive them, tells guests that AI helps write the replies, and makes it plain how a guest can contact her directly.